While tidying her startup's central Claude Code configuration, Mei spots an access token that a colleague pasted in weeks ago. She deletes the line, saves, and marks the ticket as done.

The ticket needs one more step. Mei was editing server-managed settings, the configuration that Owners on Claude for Teams or Claude for Enterprise maintain under Organization settings > Claude Code > Managed settings in the claude.ai console. Taking a secret out of a server-managed configuration removes it from the current version only. The earlier versions of that configuration still contain it.

Mei therefore has to do both things: remove the token from the configuration and rotate it, replacing the old value with a new one. The same rule applies to any secret that has ever been saved in a server-managed configuration.